**Q: Porting older bot code to Zoom Video SDK 2.4.12 on Linux. Which method calls changed?**

The video-sdk/linux skill in the partner-built Zoom plugin (anthropics/knowledge-work-plugins) gives four example method changes for 2.4.12:

| Earlier call | SDK 2.4.12 |
|---|---|
| `message->getSenderUser()` | `message->getSendUser()` |
| `info->getSpeaker()` | `info->getSpeakerName()` |
| `sender->send()` | `sender->Send()` |
| `user->getVideoStatus()` | `user->GetVideoPipe()->getVideoStatus()` |

`getSpeakerName()` returns a `const zchar_t*` directly. The change to `Send()` is in the capital S. Video status is now reached through the user's video pipe, obtained with `GetVideoPipe()`, instead of through the user object itself. The skill treats these as examples from 2.4.12 and notes that signatures change between SDK versions, so always verify each call against your current SDK headers.